**Sidebar or framed region: where a Claude Code mod's content appears**

One person runs a Claude Code mod's command and sees a sidebar next to the transcript. Another runs the same command and sees a framed region sitting above the prompt. Both are looking at the same thing, which Claude Code calls a pane. The difference comes from the terminal: the sidebar form appears when the terminal is wide and fullscreen, and the framed region above the prompt is what appears otherwise.